# Code review: a per-group activity rollup in Python

This Python function processes the parsed JSON from `GET /v1/organizations/analytics/users` (List User Activity, a beta organization analytics endpoint of the Claude API for Claude Enterprise organizations, called with a `read:analytics` key). The request was sent with `group_by[]=rbac_group_id`, which aggregates members into one row per RBAC group.

```python
def rollup(body):
    groups = {}
    for row in body["data"]:
        groups[row["rbac_group_name"]] = row["last_activity_date"]
    return groups
```

**The dictionary key is wrong.** `rbac_group_name` is a display name, returned when name resolution is available. It is null when the group has been deleted or its name could not be resolved, so several groups could collapse into one `None` entry. The stable key is `rbac_group_id`, the tagged identifier of the form `rbac_group_...`. Its spelling matches the spend-limits API, and it is present here because the request grouped by `rbac_group_id`.

**Pagination is ignored.** The body holds `next_page` beside `data`. That field is an opaque cursor, and only a null value means that no more results exist. The function should hand it back to the caller.

**The date needs a careful label.** On a grouped row, `last_activity_date` is the latest day that any member of the group was active, so one active member is enough to set it. In single-day mode it is simply the requested `date`. The field is also optional, so direct indexing can fail.

```python
def rollup(body):
    groups = {}
    for row in body["data"]:
        groups[row["rbac_group_id"]] = {
            "label": row.get("rbac_group_name") or row["rbac_group_id"],
            "latest_member_activity": row.get("last_activity_date"),
        }
    return groups, body["next_page"]
```